**Can I choose the moment a tool runner conversation gets compacted? A token count isn't the signal I care about.**

Yes. Compaction, which summarizes a long conversation, doesn't have to be tied to a token threshold. The tool runners in the Claude TypeScript and Ruby SDKs each have a method that lets your own code make the decision.

In TypeScript, call it on the runner returned by `client.beta.messages.toolRunner`:

```typescript
runner.compactBeforeNextTurn();
```

Ruby's equivalent is the `#compact_before_next_turn` instance method on the runner from `client.beta.messages.tool_runner`:

```ruby
runner.compact_before_next_turn
```

For automatic behavior, the alternative is a `compact_20260112` edit with an `input_tokens` trigger under the `compact-2026-01-12` beta. Reach for the method when the timing should come from your application logic.